**Getting Claude Code to treat a GitHub-hosted mod as yours**

An organization's mods load where users' mods don't, so Claude Code has to recognize that a mod, a plugin that runs code inside it, came from the organization. For one hosted in a GitHub repository or another remote marketplace, this needs v2.1.324 or later and three entries in managed settings: the marketplace declared in `extraKnownMarketplaces`, the plugin set to `true` in `enabledPlugins`, and the id placed in `appendPlugins` or `prependPlugins`. A `prependPlugins` list should also carry `sec-default@builtin`, which retains the built-in guard policy mod. To decide when the code updates, pin both the marketplace and the mod's entry.